**A dropped connection that asks for sign-in instead of redialing**

Rare retries plus a request to sign in replaced repeated redialing for certain dropped connections on 2026-11-10. The condition was that a jump host had already prompted the person for a password or a code while running Claude Desktop v5.1231.0. This applied on Mac and Linux, to Code sessions over SSH that reach their host through several jump hosts.